**Q: A while back I set up the `docker/` self-hosted sandbox demo from anthropics/claude-quickstarts with `agents/setup.sh`, and my `.env` has `CLAUDE_*_ID` lines. The demos use `ant apply` now. My old environment and key should still work, correct?**

A: Correct, for both `docker/` and `docker-memory/`. `start.sh` still honors `CLAUDE_ENVIRONMENT_ID` in `.env`, so your environment and key keep working. The limit is that `ant apply` can't adopt resources made by `agents/setup.sh`. That leaves two options. You can keep using the old resources, reading the agent and store IDs from `.env` when you run `sessions create`. Or you can archive them in the Console, run `ant apply .` fresh, and mint a key for the new environment.